A team evaluating its Claude app may want every test case to pass through the deployed code while keeping the eval's activity separable from everything else. Attributing that activity to a test account does both: the path is the real one, and what the run leaves behind belongs to the test account, which makes it isolated and simple to remove. The claude-api skill's build-eval workflow lists this approach among the ways a runner can invoke an app: hit the real prod API or endpoint with test or mock user IDs.